The teaser skill in the Investment Banking plugin of Anthropic's anthropics/financial-services repository delivers its anonymous sell-side teaser in two formats, with an optional third. It outputs a Word document (.docx) that is one page long with clean formatting, and a PDF version intended for distribution. A PowerPoint version consisting of a single slide is optional.